"Get Code" is an option in the Anthropic Console that a user clicks once a prompt has been finalized. It returns an API call for that prompt, which Anthropic describes as production-ready and something the user can deploy immediately. In the Console's workflow it follows the tools for writing, generating, evaluating, and improving prompts.